A network engineer at a logistics firm routes Google Cloud traffic through a Private Service Connect endpoint and wants Claude Desktop on 3P to reach Vertex AI the same way. He returns the address from the company's bootstrap server, which delivers configuration to the app, but the app ignores it.

His key is the right one: `inferenceVertexBaseUrl` ("Vertex AI base URL", a string, since version 1.2581.0) holds a Private Service Connect endpoint for organizations that use one. It is origin-pinned, though. Claude Desktop drops a bootstrap-delivered URL that does not share the origin of `bootstrapUrl`. Setting `bootstrapOidc` lifts the limit, and values from an MDM profile, the local configuration file or the Enterprise Admin Console are exempt.

A bootstrap-delivered value also needs user approval, unless machine-scoped device management set that server's address. `trustBootstrapDelivery` overrides that default.